**Q: Name of the payer parameter on the Usage and Cost Analytics API?**

None exists. The API has no field that states who paid and no filter on it. For Linked billing (Claude Platform OAuth, a Beta Service), you infer the payer from two values on the cost endpoint. `list_amount` is the list price for every request, while `amount` is your cost for requests that you pay for and 0 for requests that the customer pays for. A row with `amount` at 0 and `list_amount` above 0 usually means that the customer covered the entire row. Since this is the usual meaning and not a guarantee, label the result as inferred in your reports.